Repeat calls to respond in Anthropic's Safety Cases API (beta) are harmless as long as the content is unchanged. The respond request reports an organization's finding on a Safety Case and closes it. If the same response arrives a second time, the API returns 200 and leaves everything as it was. Retry logic can rely on this, provided it resends exactly what it sent before. A different valid response to the closed case is another matter and gets a 400 error.